**Q: Prerequisites for `/create-docker-mcp-tunnel`? My machine only has the older `docker-compose` binary.**

The mcp-tunnels plugin's `/create-docker-mcp-tunnel` command, which stands up an Anthropic MCP tunnel locally, begins with a preflight step that has Claude run this check and report what is missing:

```bash
docker --version && docker compose version && openssl version
```

Docker and Docker Compose are required, and so is OpenSSL 1.1.1 or later. The OpenSSL minimum exists because the certificate commands use the `-addext` flag, which is available in 1.1.1+.

Your older binary is covered. If `docker compose` (v2) is unavailable but `docker-compose` (v1) exists, the command tells Claude to use v1 and let you know that it is doing so.